A code reviewer receives a pull request titled "make the launch automation work in our account". The author changed a single line. The reviewer suspects that more of the original owner's settings remain in the file.

The file is `agent-builder.yml`, a GitHub Actions workflow in Anthropic's archived riv2025-long-horizon-coding-agent-demo. The audit in LEARNINGS.md marks four hardcoded values in it as "[must fix]", meaning that each breaks the workflow for any new deployment:

1. The top-level `env.AWS_REGION`, set to `us-east-1`.
2. The top-level `env.AGENTCORE_AGENT_ID`, set to a fixed runtime ID.
3. The `--agent-arn` flag of the `invoke_agent.py` call, a full ARN with account number and region: `arn:aws:bedrock-agentcore:us-east-1:<ACCOUNT_ID>:runtime/${AGENTCORE_AGENT_ID}`.
4. The `--region` flag of the same call, set to `us-east-1`.

The third item deserves a close look. LEARNINGS.md points out that the account number appears literally there even though `AGENTCORE_AGENT_ID` is already parameterized through the env block.